Halfway through a kitchen remodel, a homeowner asks when the old cabinets will be hauled away. The remodeler never meant to include that, but her quote said nothing either way, and now they are arguing.

The proposal-builder skill in Anthropic's Small Business plugin addresses this in its gotchas file, a reference list of proposal mistakes. The file calls for an explicit "not included" section: a list of things a reasonable customer might assume are covered but are not. Its own example is a proposal with only a scope section, where the customer assumes ductwork is part of the job and it isn't. According to the file, scope disputes are the single largest source of lost margin in service businesses, and every one of them begins with something nobody wrote down. It puts the cost of the exclusion list at three lines and says those lines prevent the argument entirely.